A yoga instructor teaching through a custom web app wants her own preview to behave like the studio mirror while she checks her posture, and she wants to be able to switch that off again. The app's developer is working with the Zoom Video SDK for Web.

The media stream has a single method for this, `mirrorVideo`, which takes a boolean. The Zoom plugin's Video SDK reference describes it as a toggle that is useful for self-view, the picture a participant sees of herself. Passing `true` enables mirroring and passing `false` disables it, and both calls are awaited.

```javascript
const stream = client.getMediaStream();

await stream.mirrorVideo(true);   // Enable mirror
await stream.mirrorVideo(false);  // Disable mirror
```

The stream must be fetched after joining, because `getMediaStream()` only works after `join()`.